**Q: Where are the docs for the CoCounsel Legal connector for Claude, and who do I contact if I need help?**

Documentation for the CoCounsel Legal connector is at https://legal-mcp.thomsonreuters.com/docs/connector-guide, and the support address is cocounselsupport@tr.com. Both appear under the Links heading of the plugin's README, which is in the `external_plugins/cocounsel-legal` folder of Anthropic's `anthropics/claude-for-legal` GitHub repository. That README also describes what the connector does, namely bringing Westlaw Deep Research into Claude for CoCounsel Legal subscribers. It includes three example prompts and lists of when to use the plugin and when not to.